Jun Tsuji's Code with Claude session on the democratization of software development starts from a claim about where the difficulty in building software now lies. According to the session's description, the barrier to building software has fallen. The description goes on to say that the real constraint has moved from one question, "can you code?", to another, "can you put the problem into words?"